Priya runs Claude Code against Amazon Bedrock at a logistics company. She has heard that an MCP server's tool calls can now continue in the background, and she wonders whether her setup gets this.

It does. The feature is MCP tasks: when an MCP server runs a tool call as a task, Claude Code moves it to the background right away and tells Claude the result when it finishes. Claude Code 2.1.319 changed MCP tasks to work in the terminal without feature-flag fetching. That covers Bedrock, Vertex, Foundry, LLM gateways and sessions with `DISABLE_TELEMETRY` set.

If Priya wants MCP tasks off entirely, she sets one environment variable:

```bash
CLAUDE_CODE_DISABLE_MCP_TASKS=1 claude
```

A different variable, `CLAUDE_CODE_DISABLE_MCP_TASK_BACKGROUND`, makes Claude Code wait for an MCP task inside its tool call instead of moving it to the background right away.